**Q: I've written campaign copy for years and I always open with the customer's problem and save the ask for last. Does Anthropic's marketing plugin order its messages the same way?**

Yes. The plugin's campaign-plan skill (`/campaign-plan`) sets a four-step message hierarchy, each step phrased as a question from the audience:

1. "Why should I care?" addresses the pain point or opportunity.
2. "What is the solution?" positions your offering.
3. "Why you?" differentiates the offering from alternatives.
4. "What should I do?" is the call to action.

The pain point or opportunity comes first and the call to action comes fourth, with the offering's positioning and its differentiation in the two steps between them.